A ruleset's bypass list is where GitHub grants the exception that an `ant apply` workflow needs when direct pushes to the default branch are blocked. Add a GitHub App to the list, then set `token` in the `actions/checkout` step to the app's installation token. Without this, `claude-lock.json`, the lockfile in which the `ant` CLI records the Claude API resources it manages, can't reach the branch. The next run then creates new resources again, or refuses to apply if a resource was also updated.